**How do I opt in to the context management beta with the `anthropic` crate? Same `client.messages()` call as usual?**

Not quite; beta API features go through a separate path. In the Anthropic Rust SDK (itself in beta), three things change: you call `client.beta()` before `messages()`, you use the types in `anthropic::types::beta`, such as `BetaMessageParam`, and you name the beta you want with `add_beta()` on the params builder. For context management:

```rust
let question = BetaMessageParam::user("Hello, Claude");
let params = MessageCreateParams::builder()
    .model(Model::ClaudeOpus5_6)
    .max_tokens(1024)
    .messages([question])
    .add_beta(AnthropicBeta::ContextManagement2025_06_27)
    .build();
let message = client.beta().messages().create(params).await?;
```

Other beta features follow the same pattern, each named with `add_beta()`.